Something seems off with the reformatting template on a school district's document server, and Grace, its developer, suspects that the file's ID never makes it into the text or that a line of instructions got deleted. She can't tell from Claude's replies alone, and she wants to read exactly what would go out.

The Prompts tab of the MCP Inspector shows that. Her template is a prompt on a Model Context Protocol (MCP) server, and the Inspector displays the generated messages that would be sent to Claude. Grace selects the prompt, fills in the required parameters, for example `doc_id` set to `outlook.pdf`, and reads the resulting user message. Two checks follow. She verifies that parameter interpolation works, meaning `outlook.pdf` appears where the ID belongs, and she confirms that the prompt contains all the necessary instructions.